Six parts in a fixed order make up each incident write-up that an engineer reads in an oncall-kit channel: (1) what's happening, (2) root cause, (3) blast radius, (4) proposed fix, (5) what was ruled out and (6) "would change my mind." A confidence level accompanies the second part. This is the standard diagnosis format of the Claude on-call agent, as laid out in `ONBOARD.md` of the anthropics/oncall-kit repository.